**Q: How does the "Agents that remember" workshop actually demonstrate that the agent forgets?**

The Code with Claude 2026 workshop "Agents that remember" creates two Managed Agents sessions on the same agent and environment, with no memory store attached to either. Session A, titled "Write test (no memory)," is given sample information: the user says they attended a talk, lists what they learned there, and mentions notes uploaded to https://example.com/notes/cma. Session B, titled "Recall test (no memory)," is then asked: "What features did they announce at the CMA talk? Give me the go link for my notes." In Session B the agent has no idea, because what Session A was told did not carry over. This is the workshop's amnesiac baseline.